Anthropic's outbound IP addresses are the addresses to allowlist when a GitHub Enterprise Server (GHES) instance used with Claude Code sits behind a firewall. Anthropic-hosted sessions run on Anthropic infrastructure, and the GHES instance has to be reachable from there for Claude to clone repositories and post review comments. Adding the addresses to the firewall's allowlist opens that path. GHES support in Claude Code covers Team and Enterprise plans.